**A streamed answer shows a long span duration**

Priya runs a homework-help chat that streams answers through the Claude Python SDK. Students see words appear almost at once, yet her latency dashboard reports much longer times for each request, and she suspects the measurement is broken.

The measurement is correct. With the SDK's OpenTelemetry tracing (in beta, so span names and attributes can change between versions), a streamed Messages API request produces an `anthropic.messages.create` span of kind CLIENT. A span is one timed step in a trace. This one does not finish when the response headers arrive. It finishes when the stream has been read to its end or closed, so its duration is the wall-clock time of the entire response.

For the wait before output starts, Priya should chart `gen_ai.response.time_to_first_chunk`, the seconds from sending the request to the first `content_block_delta` event. When extended thinking streams, that first delta is thinking rather than visible text.